**Whiteboard, annotation and subsession callbacks in the Zoom Video SDK**

`onUserWhiteboardShareStatusChanged` and `onWhiteboardExported` are the whiteboard callbacks of `IZoomVideoSDKDelegate` in the Zoom Video SDK for Windows; the second fires when a whiteboard export completes. The annotation callbacks are `onAnnotationHelperCleanUp`, `onAnnotationPrivilegeChange`, `onAnnotationHelperActived` and `onAnnotationToolTypeChanged`. For subsessions, which are breakout rooms, the callbacks include `onSubSessionStatusChanged` and `onSubSessionManagerHandle`.

```cpp
void onUserWhiteboardShareStatusChanged(IZoomVideoSDKUser* user,
                                        IZoomVideoSDKWhiteboardHelper* helper) override {}
void onWhiteboardExported(ZoomVideoSDKExportFormat format,
                          unsigned char* data, long length) override {}
```